**We've run on the Claude API for a while and I'm finally adding caching. Can I sprinkle `cache_control` on the big blocks and call it done?**

Improvised markers are the thing to avoid. A `cache_control` marker sets a cache breakpoint, and its position should come from a design. Four things guide it: the prefix-match invariant (the cacheable part is a shared prefix that stays byte-stable across requests), a classification of your inputs by how stable they are, established breakpoint patterns, and the known anti-patterns. For agent loops, the robust pattern is one explicit breakpoint on the static prefix, with top-level automatic caching handling the tail of the conversation. One cache-breaker to audit for is dynamic content placed above a breakpoint. Sort your inputs by stability first, then place the markers.